**`App.connect()` in the MCP Apps SDK**

`App.connect()` is called in the MCP App itself, meaning the interactive UI that an MCP server renders inside a conversation, rather than on the server. Call it without a transport argument. The MCP Apps SDK then detects which host the app is running in and picks the transport. This is the app-side step that lets one codebase run in Claude and in other hosts that support MCP Apps.